Mei checks in on one long documentation rewrite several times a day. She opens its row in Claude Code's agent view, the research-preview screen started with `claude agents`, and attaches, which enters the full conversation. Sometimes the session is slow to respond and shows a `Session is starting` note, so she has been backing out and attaching again.

When that note appears after attaching, the right move is to wait. The supervisor, the background service that runs each background session's terminal in its own host process, has to restart the session's process first.

For a session she returns to often, Mei can pin it in agent view with `Ctrl+T` to keep it responsive. Because agent view is in research preview, its keyboard shortcuts may change as the feature evolves.